A lab technician purifies a short designed helical protein, sees a clean band on the gel, and then gets no usable concentration from the spectrophotometer's standard protein reading. He suspects he lost the sample.

The sequence may be the cause. That standard reading is A280, absorbance at 280 nm, and a protein with zero tryptophan (W) and zero tyrosine (Y) cannot be quantified by A280. The Binder Gauntlet skill in anthropics/life-sciences notes that this is common for small helical designs. Its developability checks therefore have Claude count W and Y in each design and, if both counts are zero, flag the design for the lab. A280 is among the sequence-only items that the skill's script `scripts/sequence_profile.py` outputs in one table, so the flag can reach the technician before he tries the measurement.